An owner who has not connected QuickBooks, PayPal or Square can still get a 30-day content brief by uploading an exported sales history. Claude identifies the export using the label shown in the owner's app. Even a pasted list of items sold with approximate dates works, provided Claude states plainly that the read will be rougher. The content-strategy skill in Anthropic's Small Business plugin describes working without connectors as "a supported path — not a degraded one."